Type-checked code for dynamic workflows in Claude Managed Agents (beta) needs types for two things: the agent's `multiagent_20261001` configuration block and the `workflow_run.*` events. Both come with the SDK release that introduced dynamic workflows, which for Python means version 1.13.0 or later. Python and TypeScript projects refer to the block's type by one shared name, `BetaManagedAgentsMultiagent20261001Params`. In TypeScript the block is written as follows:

```typescript
multiagent: { type: "multiagent_20261001", workflows: { type: "enabled" } }
```